Retrieval quality and injection resistance are the two checks that determine whether a contributed connector ships by default with one of Anthropic's legal plugins. Passing them earns a place in the default `.mcp.json`, the file in each plugin directory that lists its connectors. A submission that doesn't pass gets an entry in the plugin's README instead, so users can add it on their own. The testing is run against the plugin workflows ahead of the merge, as CONNECTORS.md in Claude for Legal explains.